**How to specify the tables, plots and listings in Section 9.4**

The Step 4 reference of Anthropic's clinical-trial-protocol skill, in the anthropics/healthcare repository, tells Claude how the statistical section of a draft protocol should lay out its displays. Four of them are specified as follows.

1. **Set up the baseline table (9.4.5).** Table 1 has three columns: Intervention Arm, Control Arm and Total. Its rows cover demographics (age, sex, race, ethnicity), disease characteristics (duration, stage/severity, baseline primary endpoint value), prior treatments, baseline efficacy measures and baseline laboratory values. Show continuous variables as mean ± SD and median (range), and categorical variables as n (%).

2. **Add the interim analysis plan (9.4.6), if interim looks are planned.** Give each look a row with its timing, information fraction, efficacy boundary, futility boundary and alpha spent. State that confidence intervals and p-values are adjusted for multiple looks and that estimates are adjusted for early stopping bias if applicable. An early stop is reported with its reason, its results and the analyses conducted.

3. **Describe the forest plots (9.4.7).** Each subgroup's treatment effect, whether a mean difference, odds ratio or hazard ratio, is displayed with its 95% CI next to the overall effect. The results go in the exploratory analyses section with an exploratory label and acknowledged limitations, since they are not adjusted for multiplicity and may be false positives.

4. **Define the appendix listings (9.4.8).** Individual participant data are listed, not summarized in tables. The listings cover demographics, adverse events, concomitant medications, laboratory data with CTCAE severity grade, efficacy endpoints and protocol deviations. Sort them by treatment group, then subject ID, then visit or date. They back up the summary tables, are available for regulatory inspection and reveal individual participant patterns.